The audit of agentic cases in Claude Platform's eval health checklist targets eval items that ask an agent to diagnose or fix something. Its question is how much of the investigation the prompt already hands over. Three giveaways are the log line, the failing test name and the file. A prompt containing any of them measures whether the model can read a hint, while the ability to find that hint goes untested.